**Claude for M365 Sentry error reports before November 2026**

Sentry error reports that the Claude for M365 add-in sent with a Claude account sign-in held more until November 2026. They included the text of the error and the names of files, skills, and connectors, which could include conversation and document content. The add-in now removes the error text and those names from the fields known to carry them before sending, although its filter matches field names and leaves such text in any field it does not name.